**Meeting customers' security practices through a trusted provider**

Complying with customers' security practices, and assuring those customers that their data is safe, weighed heavily when one AI coding assistant picked a model. Anthropic's case study says that working with a trusted infrastructure provider added to customers' peace of mind, and that the availability of Claude through that provider was key to the decision. The arrangement it describes is Tabnine using Claude in Amazon Bedrock.